The purpose of the wait tool (`wait_20261101`) is to cover the stretch when Claude has nothing else to do or say until an async tool result arrives. Without it, Claude could only check on the work again and again or end its turn with nothing to say. The tool is part of async tools on the Claude Messages API, supported on Claude Opus 4.8 and newer models, and your application answers its calls. It isn't the only path: when Claude has a report or an answer for the user, it can say so and end its turn.